Single-model tuning is the step that comes before any two-model design on the Claude Platform. It has two parts, done in order. First, sweep effort: run your tasks on the model you already use at different effort levels, such as `low`, `medium` and `high`, and compare score and cost. Most workloads need nothing further. Second, if the sweep leaves a gap, work out what the stronger model costs when it runs alone at low effort. Adding a second model, as an advisor or orchestrator pairing, is considered only after both parts.